The determination block of the supplier-caused flag contract, in Anthropic's claude-for-manufacturing plugin, requires several fields besides the verdict and its confidence. They are `contract_version` (an integer), `site`, `ncr_ref` (the originating NCR, or nonconformance report), `is_leading_candidate` (a boolean saying whether this was the top-ranked causal chain or a lower one) and `competing_candidates` (a list of strings giving the other candidate causes and their standing). `capa_ref` points to the 8D where one has been drafted; it may be null and is marked "Degrades" rather than required. The worked example includes:

```yaml
contract_version: 2
site: Fairview
is_leading_candidate: true
```